**Shell gateway settings and background sessions opened from another folder**

Setting an LLM gateway in your shell does not cover every Claude Code background session. When the session is opened from another folder, the gateway isn't passed to it. Claude Code announces the missing gateway either with `No LLM gateway: opened from another folder · respawn from <folder>`, which points to a folder to respawn from, or with the longer explanation `No LLM gateway: a gateway set in your shell isn't passed to a session opened from another folder`.